**How can code tell whether an idle session needs my input?**

My handler for Claude Managed Agents fetches the `session.status_idle` event. What should it inspect to decide if we're the blocker, and how does it know which items to answer?

**Answer:** Two fields under `stop_reason` cover it in Claude Managed Agents (beta):

- `stop_reason.type`: the value `requires_action` means the session is waiting on you.
- `stop_reason.event_ids`: this lists the events that the session is waiting on, which are the ones to answer.

Use the most recent idle event, which you get by listing events with `types` set to `session.status_idle`, `order` set to `desc`, and `limit` set to `1`. This check covers idle sessions only. With open workflow runs or async tools, a tool call can wait for your answer while the session stays `running`.